**VideoPlayerContainerComponent as the video grid**

`VideoPlayerContainerComponent` is the required wrapper for video players in `@zoom/videosdk-react`, and the Zoom plugin's complete example uses it as the call's video grid. The participants returned by `useSessionUsers()` are mapped inside it. Every participant gets a `div` tile keyed by `participant.userId`, containing a `VideoPlayerComponent` for the stream and the participant's `displayName`.

```tsx
const participants = useSessionUsers();

<VideoPlayerContainerComponent className="video-grid">
  {participants.map(participant => (
    <div key={participant.userId} className="video-tile">
      <VideoPlayerComponent user={participant} />
      <div className="participant-name">{participant.displayName}</div>
    </div>
  ))}
</VideoPlayerContainerComponent>
```